**The Microsoft 365 entry in Claude Desktop (Claude for Government)**

**Microsoft 365** appears under **Plugins > Connectors** in each member's Claude Desktop after an administrator saves the **Microsoft 365** card on the Config page. Earlier versions list it under **Customize > Connectors**. The member selects **Connect** and signs in with their Microsoft work account. What opens next depends on the device: one that meets the brokered sign-in requirements shows the operating system's account picker, and any other device opens the default browser.